The re-run failures lever on Claude Platform reserves higher effort for the tasks that did not succeed the first time, in place of running every task at `high`. Anthropic's tests put the saving at about 40% compared with the all-`high` approach, and the pass rate was the same or slightly better. Quality is not reduced. The price is latency, since each failing task needs a second attempt.